**Search tool first, booking tool later, all in one Go run: how?**

*I'd like Claude to get the booking tool only once the search phase is over.*

The beta tool runner in Anthropic's Go SDK for the Claude API can change its tools mid-run. `AddTools(tool)` makes a tool available and `RemoveTools(tool)` drops one:

```go
runner.AddTools(bookingTool)
runner.RemoveTools(searchTool)
```

Both methods have a prerequisite: put `anthropic.AnthropicBetaInlineTools2026_09_15` in `Betas`. To find the moment when searching has finished, step the runner with `NextMessage()` or `All()` and read each message as it arrives. In the snippet, `runner` comes from `client.Beta.Messages.NewToolRunner`, and `bookingTool` and `searchTool` are tools you built for it.